**Decision guide: which provider package of the Anthropic C# SDK matches your provider?**

The Anthropic C# SDK has five provider packages, each named after the provider that it is for. Start from the exact name of your provider and find its row.

| Provider | C# package |
|---|---|
| Bedrock | `Anthropic.Bedrock` |
| AWS | `Anthropic.Aws` |
| Vertex AI | `Anthropic.Vertex` |
| Google Cloud | `Anthropic.GoogleCloud` |
| Foundry | `Anthropic.Foundry` |

If you need the Foundry provider, the choice is direct: `Anthropic.Foundry` is that package.

Two pairs of rows deserve a slower look before you commit.

*Bedrock or AWS?* These are two packages. The Bedrock provider is `Anthropic.Bedrock`, while the AWS provider is `Anthropic.Aws`. When a teammate says only "use the AWS one", ask whether they mean the AWS provider or the Bedrock provider, since the answer determines which package name goes into the project.

*Vertex AI or Google Cloud?* Here too the C# SDK keeps two packages apart. Pick `Anthropic.Vertex` when the requirement says Vertex AI, and pick `Anthropic.GoogleCloud` when it calls for the Google Cloud provider.

Spelling matters when you write the choice down. The Vertex AI package drops the "AI" and is just `Anthropic.Vertex`. The AWS package is cased `Anthropic.Aws`, with only the first letter of the suffix capitalized, and `Anthropic.GoogleCloud` joins its two words with no dot or space between them.